**Q: Zoom's Windows Meeting SDK delivers raw video as YUV420 with separate planes, right? How do I read them?**

Yes. As the Zoom plugin's zoom-meeting-sdk-windows skill shows, raw frames from the Zoom Meeting SDK for Windows arrive in YUV420 (I420) format, made of a Y plane, a U plane and a V plane, inside a `YUVRawDataI420` object. Two methods give the dimensions:

```cpp
int width = data->GetStreamWidth();
int height = data->GetStreamHeight();
```

Here `data` is the `YUVRawDataI420*` passed to `onRawDataFrameReceived`. Three more methods on the same object return the planes. `GetYBuffer()` gives the Y plane, which holds brightness. `GetUBuffer()` gives the U plane, the blue-difference, and `GetVBuffer()` gives the V plane, the red-difference.